An engineering lead who compares two entries in the Claude lineup may find that every specification and every price matches, with one entry marked "Verification required." The unmarked entry is Claude Fable 5.2, and the marked one is that same model reserved for verified organizations. Getting access means submitting an application to the Anthropic verification program that covers the intended use case, such as the Cyber Verification Program. The restricted entry is called Claude Mythos 5.2.